Jonas, a backend developer, spends his day in Claude Code and has found Anthropic's collection of ready-made task packages on GitHub. He wants Claude Code to know about that collection so he can pick from it without leaving his session.

The anthropics/skills repository can be registered as a Claude Code Plugin marketplace. It contains Anthropic's implementation of skills, which are folders of instructions, scripts and resources that Claude loads dynamically. Jonas runs one command in Claude Code:

```
/plugin marketplace add anthropics/skills
```

Registering the marketplace is the first step, and installing a specific set of skills comes after it. The repository's README lists two plugins to choose from at that stage, `document-skills` and `example-skills`, which appear under the name `anthropic-agent-skills`. Once a plugin is installed, Jonas can use one of its skills just by mentioning it.